A 404 `not_found_error` for a model has a specific meaning on Claude Models on Google Cloud (Anthropic managed): the Anthropic organization has no access to the model named in the request. The remedy is to use another model. Model IDs on this platform follow the Claude API's form, such as `claude-opus-5-6` or `claude-sonnet-5-6`, with no prefix and no `@` date separator.